Whenever a Claude Code command seems to be missing after an update, Dmitri, a mobile developer, uninstalls the tool and reinstalls it. Today `/notifications` isn't available just after a fresh install, and he is about to repeat the routine.

Restarting is the step to try. `/notifications` depends on feature flags, the switches Claude Code fetches from Anthropic to turn some features on, and a flag-gated feature can be missing right after an install or upgrade. Dmitri exits the session and starts a new one on the same machine:

```bash
claude
```

The restart helps only if the first session fetched the flags, since that fetch is what saves them on the machine. Variables that can turn fetching off include `CLAUDE_CODE_DISABLE_FEATURE_FLAGS`, `DISABLE_TELEMETRY`, `DO_NOT_TRACK` and `CLAUDE_CODE_DISABLE_NONESSENTIAL_TRAFFIC`. A session started by the VS Code extension also skips the fetch while VS Code's telemetry setting is off.